**Three things to check before deploying a Claude skill**

An NDA review skill asked to analyze a lease or review an employment agreement should stay dormant. Given incomplete or unusual input, a skill should return output that is degraded yet still useful, or say what it needs to continue. Faced with a typical request, it should work as intended. These checks correspond to out-of-scope requests, edge cases and normal operations, the three scenarios of the pre-deployment test matrix that Anthropic recommends in "How to create Skills," its guide to custom instructions for Claude.